**I'm building my first Contact Center app that runs inside the Zoom Client, and I'm not sure what order things should happen in. Where do I begin?**

Begin by configuring the SDK capabilities. The partner-built Zoom plugin for Claude, in the anthropics/knowledge-work-plugins repository, lays out five steps for this runtime in its Contact Center web reference, "Web Lifecycle and Event Model":

1. Configure SDK capabilities.
2. Read the running context.
3. Read the engagement context and status.
4. Subscribe to events.
5. Maintain engagement-scoped state.

In that order, both reads come before the subscriptions, and the running context is read ahead of the engagement context. "Engagement-scoped state" in the last step means state tied to a particular engagement, and the same reference advises keying all session data by `engagementId`.